**Q: Can Claude look through my old conversations in Chat when Claude Desktop runs on a third-party provider?**

No. In Claude Desktop on 3P, the name for that setup, chat-history search isn't available in Chat, so Claude won't search your past chats there. Nightly summaries aren't available in Chat either.

Memory is still a feature of Claude Desktop on 3P, and it's stored on the device. If you're coming from claude.ai on a Claude Enterprise plan, the history import brings over chats and projects, and you copy your memory over by hand.